**Q: My memory store object on Bedrock has a `resource_arn` field. That's the IAM role tied to the store, right? And mine is null, which worries me.**

It isn't a role. On a Managed Agents memory store (a named container for agent memories) in the Claude API beta on Amazon Bedrock, `resource_arn` is the ARN, or Amazon Resource Name, of the memory store itself. The value is at most 512 characters long and never changes.

Null is a valid value: `resource_arn` is null for a store that was created without one, so your code should handle both a string and null.

An IAM role ARN can appear elsewhere in the object. The `created_by` field identifies the caller that created the store and may carry an `arn` such as `arn:aws:iam::111122223333:role/ExampleRole`.